A big number with a small label, supporting stats and a gradient accent is the default way to open a web page, and it should appear only when it truly is the best option. The preferred approach for the hero, the part viewers see first, is to lead with whatever is most characteristic of the subject's world. That might take the form of a headline, image, animation, live demo or interactive moment, chosen deliberately. This advice on heroes is given by the frontend-design skill in the GitHub repository anthropics/claude-plugins-official.